**Usage credits on Claude plans**

Usage credits can be enabled on five kinds of Claude plan: Pro, Max, Ultra, Team and seat-based Enterprise. On these same plans, the usage settings page (Settings > Usage) also shows how much of the plan's limit has been used. The instructions to follow for enabling usage credits depend on the plan, with separate guidance covering Team and seat-based Enterprise plans.